Each time Wei launches his lab-inventory assistant, it pauses while it converts every function description into numeric form, although nothing has changed since yesterday.

Those numbers are embeddings, the representations of meaning that his code uses to match Claude's `tool_search` queries to relevant tools. His assistant follows the client-side tool search pattern from the Claude Cookbook recipe "Tool search with embeddings" (November 24, 2025), which is written in Python with the `anthropic`, `sentence-transformers` and `numpy` packages and the beta header `advanced-tool-use-2025-11-20`.

The recipe names this improvement among its next steps: persist the embeddings by caching them to disk. Doing so avoids recomputing them on every session and reduces startup time. Wei computes the embeddings for his tool library once, saves them to disk, and has later sessions load the saved copy. Since this is a suggested extension, he writes the saving and loading code himself.